A developer who wants a listener in the email-agent demo (Anthropic's claude-agent-sdk-demos repository) to run at a fixed hour sets that hour in the scheduler configuration. Listeners are TypeScript scripts that export a `ListenerConfig` and a handler, and `ListenerConfig` has only `id`, `name`, `description`, `enabled` and `event`, with no field for a cron expression. For a 9am run, as in the `daily_summary` example, the scheduler configuration gets `"0 9 * * *"`, while the listener itself declares `event: "scheduled_time"`.